**I listed my server under `mcp_servers` on a Managed Agent. What goes in `tools` to include its tools, and do I lose the built-in ones?**

Add an `mcp_toolset` entry, and keep the built-in toolset next to it. For Claude Managed Agents in the TypeScript SDK (beta, `client.beta.agents.create`), the entry's `mcp_server_name` matches the `name` you gave the MCP server in `mcp_servers`.

```typescript
mcp_servers: [
  { type: "url", name: "my-tools", url: "https://my-mcp-server.example.com/sse" },
],
tools: [
  {
    type: "agent_toolset_20260401",
    default_config: { enabled: true, permission_policy: { type: "auto" } },
    configs: [
      { name: "web_fetch", enabled: false },
      { name: "web_search", enabled: false },
    ],
  },
  { type: "mcp_toolset", mcp_server_name: "my-tools" },
],
```

`agent_toolset_20260401` is the built-in toolset. It shares the `tools` array with the MCP entry, so one agent can have both.